**Compaction over clearing for results that can't be re-fetched**

Compaction, which summarizes the context window, is preferred over tool-result clearing when an agent's tool results aren't easily re-fetchable. Ephemeral APIs and uploads are examples of such results. Tool-result clearing drops old results from context and is lossless only as long as the tool can be called again. When using compaction in the Claude API for this case, watch the summary's fidelity on those specific results, because compaction is lossy. The recommendation is a hypothesis to test on your own agent.